**The constant k in reciprocal rank fusion**

The constant `k` in reciprocal rank fusion (RRF) is the number added to a document's rank before the reciprocal is taken, as in `RRF_score(d) = Σ(1 / (k + rank_i(d)))`, where `rank_i(d)` is the rank of document `d` in the i-th ranking. It is often set to 60. Claude Academy's Building with the Claude API course departs from that common value in its worked example of merging vector and BM25 rankings, using `k` = 1 for clearer results.